**A colleague of mine mentioned something called freee-mcp and said freee put it out as open source themselves. Is that right, or is it a community project? And has anyone from the company explained the thinking behind it?**

Your colleague has it right. freee released freee-mcp as official OSS, meaning open-source software that comes from freee itself. As for the thinking behind it, Ryu Yokoji, freee's Co-Founder and CAIO, walked through the design philosophy of freee-mcp in a Code with Claude session. That same session presented freee's ground-up rebuild of its product to become the SaaS that AI finds easiest to use.